**Web access in Claude Desktop on third-party (3P)**

Claude Desktop on third-party (3P) gives Claude two ways to work with web pages in tasks and Code sessions. The first is Claude in Chrome, Anthropic's browser extension, which works in the user's own Google Chrome or Microsoft Edge. The second is the built-in browser, which appears as a **Browser** pane in tasks and Code sessions. Claude in Chrome is limited to organizations managed from the Enterprise Admin Console, and the built-in browser is off by default.